**Three kinds of "out of date" in one inherited project**

Hannah has taken over an invoice-parsing service that calls the Claude API. It uses an older model, an old major version of the Anthropic SDK and an older API version, and she was about to fix all three by search and replace.

Claude Code's bundled `/claude-api` skill has a separate subcommand for each job, typed at the Claude Code prompt:

- `/claude-api migrate` updates existing Claude API code to a newer model. It predates v2.1.221.
- `/claude-api upgrade` moves the project's Anthropic SDK to a new major version and updates the code for its breaking changes. It needs Claude Code v2.1.236 or later.
- `/claude-api api-version` updates the code for a newer API version, then switches requests to that version. It needs v2.1.307 or later.

With v2.1.307 or later installed, Hannah has all three.